**Reference card: files in the working directory of a multi-session Claude agent**

Files on disk let a long task survive the clearing of a context window. Claude's latest models are extremely effective at discovering state from the local filesystem, so starting a brand new window is worth considering in place of compaction (condensing the existing context), and in some cases it is the preferable route. The file names below are example conventions for current Claude models, including Claude 4.6 and later models and Claude Haiku 4.5.

**`init.sh`**
A setup script that Claude writes to start servers gracefully and to run the test suites and linters. With it in place, a session that begins from a fresh window avoids redoing setup work.

**`tests.json`**
Structured test state: a `tests` array whose objects have `id`, `name`, and `status`, followed by summary counts. Statuses are `passing`, `failing`, and `not_started`. A shortened example:

```json
{
  "tests": [{ "id": 1, "name": "authentication_flow", "status": "passing" }],
  "total": 200,
  "passing": 150,
  "failing": 25,
  "not_started": 25
}
```

**`progress.txt`**
Freeform session notes. Typical entries record completed work ("Fixed authentication token validation"), what comes next ("Next: investigate user_management test failures (test #2)"), and reminders, for instance that removing tests could lead to missing functionality.

**When the framework gets built**
The tests and setup scripts come from the very first context window, which gets a prompt of its own devoted to establishing that framework. Later windows use a different prompt and iterate on a todo-list.